A bookkeeping firm wants an agent to enter supplier invoices into an old desktop accounting program. The developer's prompt reads "process today's invoices", and the program always shows the same confusing confirmation dialog.

The computer use tool on the Claude API gives Claude screenshot, mouse, and keyboard control of a desktop that the application runs, and prompting is the way to improve its performance here. Anthropic recommends well-defined tasks with explicit instructions for each step, so the one-line goal becomes a list: open the entry form, fill in the fields, save, confirm. Invoice entry repeats, so the prompt should also include example screenshots and tool calls from successful outcomes. Issues that keep recurring, such as that dialog, and tasks known in advance belong in the system prompt as explicit tips or instructions.